An admin who attaches a bundle or writes instructions for one workspace or channel will find that Claude Tag ignores them in a channel shared across Enterprise Grid workspaces in Slack; workspace and channel memory doesn't arrive there either. The behavior can't be overridden channel by channel. In the grid-shared channels where Claude Tag does answer, it runs only on the organization-wide settings of the page named `Slack`, at the top of the `Channels` tab under `Claude’s access`.